A script that loops over linked organizations and appends each response's key list to a report will normally record the same Compliance Access Keys again and again. The list covers the whole parent organization, whichever linked organization appears in the path. Only a key for one organization behaves differently, showing just that organization's keys. The list in question is the `api_keys` array in the effective organization settings response of Anthropic's Compliance API.